**Capping how long a single wait lasts in the Claude Messages API**

An application that runs slow tool calls may want an upper bound on each pause while results are pending. In the Claude Messages API, that bound is communicated to the model but never applied by the API, which means the application keeps the clock and sends its next request once a result is ready or the time is up. Any value from 1 to 86400 seconds is accepted, and the setting can be omitted. It is the `max_wait_seconds` field of the tool named `wait`, whose type is `wait_20261101`.

```json
[{"type": "wait_20261101", "name": "wait", "max_wait_seconds": 86400}]
```